Leila sells handmade ceramics online and has a new glaze to announce. She keeps guessing at when to post, and she suspects a good hour on one network is a poor one on another.

The `metricool-best-time` skill in the Metricool Social Media Management plugin for Claude is built for that question. It gives the best days and hours to post on each of the user's networks, using Metricool. For every network it shows the top three slots, expressed in the brand's time zone, so Leila can read the times as they apply to her brand. It then offers to schedule a post in the top slot, which lets her move from seeing the ranking to booking the glaze announcement. The skill works through the Metricool connector and her Metricool sign-in.